A department head asks why an analyst who talks to Claude all day has vanished from the chat-usage dashboard. The dashboard filters the legacy Claude Enterprise per-user report, `GET /v1/organizations/analytics/user_usage_report` (API key scope `read:analytics`), to the product values `chat` and `cowork`.

The analyst has turned on Chat and Cowork unified, which puts Cowork's features inside claude.ai chat. For a member who has it turned on, chat and Cowork usage is reported under the product value `chat_cowork_unified` instead of `chat` or `cowork`. Calling the report with `group_by[]=product` reveals those rows. The dashboard owner can also add `products[]=chat_cowork_unified` to the filter, with one condition: the value is accepted as a filter only where Chat and Cowork unified is available. If the dashboard is rebuilt as a new integration, it should call `GET /v1/organizations/analytics/usage` in the Usage and Cost Analytics API.